**Q: Should every action in my computer-use driver return a fresh screenshot? I figured a click has to show what happened.**

No. In a driver for the Anthropic Python SDK's beta computer toolset (a `BetaAbstractComputerToolset20260801` subclass), the return type depends on the tool. `screenshot` and `zoom` return a `BetaScreenshotResult`. `cursor_position` returns a `BetaComputerCursorPositionResult`. Every other tool, including the clicks, `type`, `scroll` and `wait`, returns nothing or one line of text for the model.

```py
def screenshot(self, context, input) -> BetaScreenshotResult:
    return BetaScreenshotResult(data=self.backend.png_base64())

def type(self, context, input) -> None:
    self.backend.type(input.text)
```

`BetaScreenshotResult` is imported from `anthropic.tools.computer`, and `self.backend` is your own connection to the desktop.